**Timing exercise: one user, three pauses, one message thread**

A language-practice app uses message threads, a beta feature of the Claude Messages API in which the API keeps the conversation so that each later request carries only the new messages. The last response that the API stored for a learner arrived at 10:00, and nothing has used the thread since. What should the app assume at each moment below?

*10:03, the learner replies.* Three minutes have passed, which is inside the planning window of 5 minutes after the last stored response. Sending only the new message is the intended use. Threads are best-effort, though, so even here the app can't treat the thread as guaranteed.

*10:09, the learner replies.* The app should plan as if the thread has expired, because more than 5 minutes have gone by since the stored response.

*11:15, the learner returns from a class.* The thread is gone. The API deletes every thread no more than 1 hour after its last use, and that limit passed at 11:00.

The second and third cases have a straightforward path, provided that the app kept its own copy of the conversation. By default the Messages API is stateless: it expects the full history on every request. The app rebuilds `messages` from storage, with the earlier turns first, then the `content` of Claude's latest response, unchanged, as an `assistant` message, and finally the learner's new `user` message.

The two numbers do different jobs. Five minutes is the figure to design around, and 1 hour is the outer bound on deletion. Neither one makes a thread a place to store a conversation, and the application holds the whole transcript in all three cases.